**How do I tell when it's time to turn effort down on Claude Fable 5, and how much quality am I giving up?**

Two signals point downward. One is a task that completes but takes longer than necessary. The other is that you want a faster, more interactive working style.

Effort is the primary control for trading intelligence against latency and cost on Claude Fable 5. In the Messages API you set it with `output_config.effort`, and the default is `high`. To step down, pass `medium` or `low`:

```json
"output_config": {"effort": "medium"}
```

The loss may be smaller than you expect. Lower effort settings on Claude Fable 5 still perform well, and they often exceed what prior models achieved at `xhigh`. Keep `xhigh` for your most capability-sensitive workloads.